"Why did I make certificates if the port isn't HTTPS?" asks a developer wiring a translation agency's glossary MCP server to Claude. The proxy container accepts plain connections on port 8080, yet the install had him create a key and a certificate.

With MCP tunnels on Claude Platform (research preview), the proxy listens on `:8080` over plain WebSocket, and TLS sits one layer further in. The handshake, called inner TLS, takes place inside the WebSocket stream and uses the server certificate and key that the proxy config names:

```yaml
listen_addr: ":8080"
tls:
  cert_file: /data/tls.crt
  key_file: /data/tls.key
```

Anthropic checks this inner handshake against the registered CA. In the manual Docker Compose flow, that is the CA he adds on the tunnel detail page in the Claude Console, so `data/tls.crt` is signed by it.